Tomás writes his own stream handler for a voice assistant and adds up the token numbers from each event. His totals risk coming out too high, and he is unsure which event says why the reply ended.

In a streamed response from the beta Messages API (`POST /v1/messages`), the `message_start` event carries a `BetaMessage` in its `message` field. The `message_delta` event carries `delta`, `usage`, `context_management` and optionally `input_transformations`. Inside `delta` are `container`, `stop_details`, `stop_reason` and `stop_sequence`, so that is where Tomás reads how the message stopped. The `input_tokens`, `cache_creation_input_tokens`, `cache_read_input_tokens` and `output_tokens` counts in the `message_delta` event's `usage` are cumulative. They are running totals, so he should keep the latest values and not sum them across events. The three input counts can be null, so his handler has to allow for that.